**New to multiagent setups here. In Anthropic's orchestration mode example, how is the main model supposed to know what to hand to subagents before it has looked at anything?**

It's encouraged to look first. The example's `Workflow` tool is a custom Claude API tool that accepts a list of subtask prompts and runs them as parallel agents. Its description recommends a hybrid approach as a useful default: the model scouts inline, meaning it investigates the task itself in the main loop, to discover the list of work items. Then it fans subagents out over that list. For a code review, this could mean inspecting the project to learn which components exist and then submitting a subtask for each component in a `Workflow` call. The description presents this as a default, not a requirement.